An organization-only app is a Sign in with Claude OAuth app (beta) that accepts sign-ins only from members of one Claude Console organization. It goes live without review, but opening it to other people later can stop those members from signing in until Anthropic approves the app. For an app that Anthropic hasn't approved, the option available under **Who can link** is **Test users only**. Add up to 10 members under **Test users** before you save that option, and then publish the app for review.